`agent_01J8XkN5uT3vHpLqRfWdY2` is an example of an agent ID, and `env_01K2mPsT7hNwR4jXuLvCqD8` is an example of an environment ID. In Claude Managed Agents, a beta feature, these two kinds of identifier link an agent built in the Claude Console to a developer's program. The developer copies both out of Console once the agent works as expected and references both when creating a session, as in this Python SDK call:

```python
session = client.beta.sessions.create(
    agent="agent_01J8XkN5uT3vHpLqRfWdY2",
    environment_id="env_01K2mPsT7hNwR4jXuLvCqD8",
    title="My first session",
)
```